Anyone comparing a fresh run with the published score ranges should note a model mismatch. The script's default is now `claude-haiku-5-5`, while the ranges came from `claude-haiku-4-5` used with the guide's extraction prompt. Running the script again is the way to bring them up to date. The script in question is `eval_extraction.py`, and the ranges are the expected baseline of the knowledge graph evaluation in Anthropic's claude-cookbooks repository.